A backup login method belongs on every account that uses Sign in with Claude (beta), because access to Claude can be lost. Some people in Claude Enterprise organizations can't sign in with Claude, even if they signed up that way earlier. A user who deletes their Claude account also loses the option, and Anthropic doesn't notify your app of the deletion. What happens to that user's account in your product is your decision.